`routeComplexQuery(query)` is an exported function in the example `zoom-general` router of the partner-built Zoom plugin in anthropics/knowledge-work-plugins. It calls `detectSignals`, `pickPrimarySkill`, `buildChain` and `validateDecision` in that order and returns a `RouteDecision` object, whose shape is shown below. The `rationale` field carries three strings: `primary=` followed by the chosen skill, `signals=` followed by the signals as JSON, and `chained=` followed by the comma-joined chain or `none`.

```ts
export interface RouteDecision {
  primarySkill: SkillId;
  chainedSkills: SkillId[];
  confidence: number;
  rationale: string[];
  needsClarification: string[];
  warnings: string[];
}
```